A developer at a biotech startup keeps an internal table of claude.ai projects and their labels. While syncing, she sees identifiers beginning with `chan_` in some responses and wonders whether she is reading the wrong field or has been handed some other object.

The field is the right one. In responses from the project tag endpoints (beta), `claude_project_id` identifies the project. For a project in the new projects experience, as opposed to a classic project, `claude_project_id` holds the project's `chan_` ID.

Her sync code should accept `chan_` values in `claude_project_id` as valid project IDs and store them as the identifier for those projects. If a validation rule written earlier for classic projects rejects such values, that rule needs to be relaxed for projects in the new projects experience.